**Q: Is client-side fallback a request parameter? I can't work out what to add to my API call.**

It isn't a request parameter. Client-side fallback on Claude Platform is middleware in the Claude SDKs, used to fall back when a request is refused. The request field you may be thinking of is `fallbacks`, which belongs to server-side fallback.

The middleware follows its own retry rules. It has names and options in each SDK, and it differs by language, so look up the entry for the language that you write in. Anthropic's "Client-side fallback reference" gives the per-SDK names and options, the retry rules and the differences between languages.